A team that wants a linked, first-pass diagnosis posted in its Slack incident channel whenever an alert fires, while keeping the decision about the response with a person, can study Anthropic's On-Call Kit. In that design Claude does the investigating, backs each claim with a link, follows the fix until it lands and records the lessons afterward. The code lives at anthropics/oncall-kit on GitHub, licensed Apache-2.0 and copyrighted 2026 by Anthropic PBC. It is a reference implementation: its README says it is not maintained and does not accept contributions.